**Q: Our users love marketplace plugins, but I'd like to approve exactly which plugin MCP endpoints they reach from Code sessions. Does Claude Desktop on 3P have an allowlist for that?**

It does: the `allowedPluginMcpServers` configuration key. When it's set, MCP servers bundled in plugins from marketplaces, or in plugins users install themselves, connect in a Code session only when their URL matches an entry in your list.

Setting it has a second effect. The session stops loading MCP servers that users define on Claude Code's side, in `~/.claude.json`, in a project's `.mcp.json`, or with `claude mcp add`. Claude Desktop delivers these rules as managed policy (`strictPluginOnlyCustomization` set to `["mcp"]`, an `allowedMcpServers` list and `allowManagedMcpServersOnly`), which a separate Claude Code policy can replace.